Compliance API retry rules follow the HTTP status code of the error. A 400, 401, 403 or 409 is not retried until its cause is fixed. A 404 is usually not retried. After a 429, the client waits the seconds in the `retry-after` header and then tries again. For a 500, the `x-should-retry` response header must be checked first. Statuses 502, 503, 504 and 529 are generally retried with exponential backoff, unless `x-should-retry` is `false`; local sessions temporarily unavailable, a delete not run and Security posture errors are exceptions.